Six components divide the work of one proposal plugin in the Claude marketplace. Three write proposals for particular fields: creative-and-digital-proposals, events-and-field-services-proposals and marketing-proposals. The other three cover contract drafts (contracts-and-client-documents), e-signature preparation (esign-proposals-and-documents) and quotes and commercial options (pricing-and-proposal-options). Together they form the Proposal & eSign Proposals plugin by Automations.app.